A partner at a mid-sized accounting practice is willing to use an AI model for bookkeeping, but she has two reservations. Some steps she wants to sign off on herself, and afterward she wants to be able to look back at what was actually done on a client's books.

Both are addressed in the Intuit Accountant Suite plugin for Claude. Its Claude marketplace listing states: "You choose which actions need your approval, with a full audit log of completed work." The decision about where approval is required belongs to the user, so she picks the actions that must wait for her. The audit log, a record of work that has been completed, gives her the history to review later. The work the plugin supports includes categorizing and matching transactions, reconciling accounts, closing the books and running reports.